`tui` is the Claude Code setting that chooses the terminal renderer, either fullscreen or classic. `wheelScrollAccelerationEnabled` applies to fullscreen rendering, where it can turn off mouse-wheel acceleration. `theme` picks the interface color theme, which may be built-in or custom. `syntaxHighlightingDisabled` turns off syntax highlighting in diffs and code blocks. All four keys can go in any settings file: user, project, local or managed.